Building a dropdown of Claude models for a writing app, Hana loops over the parsed JSON as if it were a plain list, and her code breaks on the first iteration.

The Claude API's List Models endpoint (beta, `GET /v1/models`) returns an object, not a bare array. It has four top-level fields. `data` is the array of models, each a `BetaModelInfo` object, with more recently released models first. `first_id` and `last_id` are the first and last IDs in `data`, each a string or null, and serve as cursors for paging. `has_more` is a boolean saying whether more results exist in the requested page direction.

Hana should iterate over `data` to fill the dropdown and keep the other three fields for paging. The outline, with model fields trimmed:

```json
{
  "data": [{ "id": "claude-opus-5-5", "type": "model" }],
  "first_id": "first_id",
  "has_more": true,
  "last_id": "last_id"
}
```